A support lead at a bicycle parts wholesaler keeps pasting the same explanation into Slack: where the internal orders API lives, what it offers, and that no login is needed. The access itself already works, because an admin connected the company's OAuth 2.0 server to Claude Tag as an authorization server, which issues access tokens for Claude's API calls.

Connecting the server gives Claude access, but Claude also needs to know what the APIs are for. That explanation belongs in the custom instructions of the scope where Claude will use the API. The admin adds a line like this one:

```text
The internal orders API is at https://api.example.com; see GET /openapi.json for what it offers. Authentication is already set up.
```

The line gives Claude the host, points it to a description of the API, and states that authentication is already handled.